Grace Lindqvist looks after shared workstations in a design studio. She pasted a service account's name and password into the address of her Claude Desktop settings endpoint, in the `user:password@` style, and the app would not accept it.

Claude Desktop refuses a `bootstrapUrl` with embedded credentials. For a bootstrap server (an HTTPS endpoint returning configuration) that authenticates a device or service account, the request-headers mode is the fit. Alongside `bootstrapUrl`, Grace sets one or both of these keys:

- `bootstrapHeaders`: a JSON object of headers sent on every bootstrap fetch.
- `bootstrapHeadersHelper`: the absolute path of an executable that prints such an object on stdout.

A static credential could look like this:

```json
{
  "bootstrapUrl": "https://YOUR_BOOTSTRAP_HOST/user/bootstrap",
  "bootstrapHeaders": { "Authorization": "Basic …" }
}
```

The helper suits a short-lived token that a script on the device fetches from a secrets manager.